After submitting an asynchronous batch to Claude, a TypeScript program needs a way to pause until the work is over. Polling solves it: fetch the batch, check whether `processing_status` equals `"ended"`, sleep for a while (60 seconds, for example) and check again. In the Message Batches API, the fetch is `client.messages.batches.retrieve`, called with the batch's `id`, as in this helper built on `@anthropic-ai/sdk`.

```typescript
import Anthropic from "@anthropic-ai/sdk";

const client = new Anthropic();

async function waitForBatch(batchId: string) {
  let batch = await client.messages.batches.retrieve(batchId);
  while (batch.processing_status !== "ended") {
    await new Promise((resolve) => setTimeout(resolve, 60_000));
    batch = await client.messages.batches.retrieve(batchId);
  }
  return batch;
}
```